A create response that has `{"type": "disabled"}` is what you get for a Claude Managed Agents session (beta, header `managed-agents-2026-04-01`) created without async tools. Two requests lead there: one that leaves out `async_tools`, and one that sets it to `{"type": "disabled"}`. This value doesn't work and is rejected with a 400:

```json
"async_tools": null
```

Remove the field or replace `null` with the disabled object.